**Reference: Dates and Conditions for the Claude Science Move**

Claude Science left its standalone desktop app and is now part of Claude at claude.ai/science. Three dates govern the transition.

| Date | Who | What it means |
|---|---|---|
| December 16, 2026 | App users other than Enterprise | Access to the standalone app ended |
| January 8, 2027 | Enterprise | Access to the standalone app ended |
| March 31, 2027 | Organizations with HIPAA compliance enabled | Last date for adding app work to Claude |

The two app end dates apply even to users who can't use Claude Science in Claude yet.

**App access and adding work are separate.** Losing access to the app doesn't close the door on moving projects. Apart from the March 31, 2027 cutoff for organizations with HIPAA compliance enabled, app work can be added at claude.ai/move-claude-science at any time. On Team and Enterprise, an admin may have to allow adding first, or it may not be available for the organization yet.

**What a project brings.** Chats and files come with each project. Project memory can come as well, except in organizations with HIPAA compliance enabled. Some connections have to be set up again, remote compute among them, and an admin may need to allow remote compute beforehand.

**The order of actions matters.** Added work doesn't stay in sync with the app. Suppose a user added a project, then ran more analyses in the standalone app while it was still accessible. Those analyses reach Claude only if the user adds the work again, and that isn't possible once the project has been shared, upgraded, or archived in Claude.